**Code review: a Python response handler for the beta Claude Messages API**

The submitted function receives a parsed JSON response from `POST /v1/messages`. The helpers `run_tool` and `show` belong to the application.

```python
def handle(response):
    for block in response["content"]:
        if block["type"] == "tool_use":
            run_tool(block)
    if response["stop_reason"] in ("end_turn", "stop_sequence"):
        show(response["content"])
```

**Blocking: tools run before the stop reason is checked.** When `stop_reason` is `schema_enforcement_failed`, the output did not match the schema of the output format or strict tool. Such a response should be discarded, and its tool calls must not be executed. Put this check first:

```python
if response["stop_reason"] == "schema_enforcement_failed":
    return  # discard; do not run tool calls
```

**Blocking: most stop reasons have no branch.** The function names `end_turn` and `stop_sequence` only. The field can also be `max_tokens`, `tool_use`, `pause_turn`, `server_timeout`, `compaction`, `refusal`, `model_context_window_exceeded` or `schema_enforcement_failed`. A null needs handling only in streaming code, because `stop_reason` is null solely in the `message_start` event.

**Suggestion: record which stop sequence fired.** A `stop_sequence` stop means the model produced one of the request's custom `stop_sequences`. In that case `response["stop_sequence"]` is a non-null string identifying it.

**Suggestion: log `stop_details.type`.** This structured object, which is `null` when there is no additional detail, has types beyond `refusal` and `pause_turn`: `max_tokens` (the limit was reached), `server_timeout` (the server timeout was reached), `end_turn` (a natural stop), `tool_use` (tools were called), `stop_sequence` (a stop sequence was written), `compaction` (the server compacted the conversation), `model_context_window_exceeded` (the context window filled) and `schema_enforcement_failed` (a schema mismatch).